`edits`, an array inside the `context_management` parameter, is where a Claude API request asks for compaction, the beta server-side summarization of earlier context on Fable / Mythos 5/5.1/5.2, Opus 4.6+ and Sonnet 4.6+. The entry is `{ type: "compact_20260112" }`, spelled with an underscore. It is sent together with the beta flag `compact-2026-01-12`, which is spelled with hyphens. In the Claude TypeScript SDK:

```typescript
const response = await client.beta.messages.create({
  betas: ["compact-2026-01-12"],
  model: "claude-opus-5-6",
  max_tokens: 16000,
  messages,
  context_management: {
    edits: [{ type: "compact_20260112" }],
  },
});
```